**Comparison: how different Claude for Manufacturing skills use the plant profile**

The skills in the Claude for Manufacturing plugin share one config profile, but they touch different parts of it.

| Skill | Part of the profile | What it does there |
|---|---|---|
| Every skill | `## Plant context` block | Reads it at run time, by heading match |
| Skills that price | `## Plant rates` block | Read it, per `shared/secret-config.md` |
| `data-consolidate` | `### Approved normalizations` | Appends to it on each yes |
| `quote-build` | `### Machining data` | Reads it in the hours ladder |
| `rfq-to-quote` | `### Machining data` | Reads it in the design step |

The first two rows cover separate Markdown files. The context block lives at `profile_path`, found with `plant_setup.py find`, and is kept on the private `Plant setup: <company>` page. The rates block lives at `rates_path` and is kept on the private `Plant rates: <company>` page.

`data-consolidate` differs from the readers because it adds to the profile. The section it grows is placed directly below the ERP scope.

The two quoting skills consult machining data when a part has no current routing. That site-scoped section contains a machine-class table (work centers, cell, setup hours, tool change minutes and basis), cutting data by material and tool class (SFM, chip load in ipt and basis), a variance flag threshold and a stale interval.

Cutting data can take one of two forms: the material table, or a line reading `Fusion tool library: <name>` when the plant keeps it in a Fusion library. If the profile has neither, hours derived in Fusion rest on library defaults. `quote-build` regards such hours as first-principles and labels them accordingly.